Someone working in Claude Code may want the git branch, the working directory, or the current model visible at the bottom of the interface. Picking a theme with `/theme` handles colors, while the content shown in that bottom area is customized another way. To display those details, or other context of your choosing, configure a custom status line in Claude Code.